An engineering manager, Luis, wants his review agent's notes to stay in one living file. His home-made version writes a new dated file after every run, and the folder has become a pile of near-duplicates.

Claude's memory tool (`memory_20250818`), a file-based store under the `/memories` directory, can edit an existing file in place with its `str_replace` command. The Claude Cookbook memory tutorial (May 22, 2025), written in Python with Claude Sonnet 4.6, showed the call and its result:

```
🔧 Memory tool: str_replace /memories/review.md
✓ Result: File /memories/review.md has been edited successfully
```

Claude made this edit at the end of the first session, after reviewing a web scraper. In the second session, a completely new conversation about an async API client, Claude edited `/memories/review.md` again with `str_replace`, so the same file carried notes across sessions.